An analytics engineer, Jonas, wants Claude to query his company's BigQuery tables from Slack. The Google Cloud project sits inside a VPC Service Controls perimeter, so he did what works elsewhere: he created an access level containing Anthropic's outbound IP addresses. Claude's requests still aren't let in.

For Claude Tag this is expected. When a Google Cloud project uses VPC Service Controls, an IP-based access level doesn't admit Claude's requests through a BigQuery connection or through a Google Cloud identity. Adding more addresses to the access level won't change that.

Ingress rules are the fix. Since Jonas uses a BigQuery connection, he adds ingress rules for that connection. A team whose Claude Tag setup reaches the project through a Google Cloud identity adds ingress rules for that identity instead.